A thread list longer than 25 entries is possible in a Claude Managed Agents (beta) session, because some threads are not counted. Leave out the primary thread, any threads belonging to a workflow run, and any advisor consultation threads. The unarchived child threads that remain, idle ones included, are the ones subject to the 25-child-thread limit.